A graduate student on Claude's Pro plan watches his allowance closely during thesis season. He has had Claude build a panel for his phone that calls on Claude, and he wants to know whether it uses up that allowance while he isn't chatting.

It does. Anthropic's December 14, 2026 announcement of Claude's Home Screen widgets says that two things count toward a plan's usage limits. One is creating widgets. The other is the widgets' own requests to Claude, and these count even when the Claude app is closed.

What happens past the limit depends on a choice he has made. If he has turned on usage credits, widget creation and widget requests use those credits once he is past his plan's limit.